`Ctrl+O` toggles Claude Code's transcript viewer. The viewer shows detailed tool usage and execution, and it marks each assistant message with a timestamp and the model used. It also expands lines that are collapsed by default. MCP calls, normally a single line such as `Called slack 3 times`, are one example, and messages from your other sessions, normally a one-line `Message from @<sender>` preview, are another. In fullscreen rendering, pressing `?` inside the viewer lists the shortcuts available there.